Porting a no-thinking workload from the Claude Messages API to an agent raises a question: what replaces the `thinking.type` value that used to turn reasoning off? The answer is effort, lowered on the model that the agent runs. There is no direct equivalent, because turning off thinking is offered on the Messages API alone. The product with this restriction is Managed Agents, which always thinks.